**Q: I'm new to Anthropic's financial-services repo. Is there anything in it that tells an agent how an earnings note should be laid out?**

Yes. In the GitHub repository anthropics/financial-services, the earnings-reviewer agent plugin has an earnings-analysis skill, and one of that skill's reference files is `report-structure.md`. It sits at `plugins/agent-plugins/earnings-reviewer/skills/earnings-analysis/references/report-structure.md` and gives page-by-page templates and formatting requirements for an earnings update report produced as a DOCX. The figures in its tables are placeholders such as `$X,XXX`, `XX.X%` and `+XXbps`, so they describe the layout of the report and carry no data about any real company. The repository's README adds that its agents draft analyst work product for review by a qualified professional.